**One more try, or straight to the account team?**

A furniture manufacturer uses Claude in Azure for staff-only quoting tools. Two of its subscriptions passed the access check but weren't connected, each with a different message, and the developer wants to know which one is worth retrying.

In the Verification Portal, where Azure subscriptions are linked to Anthropic, the wording decides:

* "Claude usage in this subscription is already linked somewhere else": link the subscription one more time. If the same message comes back, contact the account team.
* "This subscription couldn't be linked": contact the account team and include the subscription ID.

In both cases the setup in Azure stays as it is, because access was verified. The retry suits this manufacturer because only its staff use the tools. A company whose own customers use Claude through its product shouldn't link again and should contact its account team.